Claude for Word may not be visible immediately after an IT administrator deploys it with the custom manifest XML file in the Microsoft 365 Admin Center. The add-in can take up to 72 hours to appear for the assigned users, and they may need to restart the Office app to see it. Once it arrives, Claude shows in Word's Home ribbon, and users sign in with their Claude credentials on first use.